**Q: Where do I add a managed MCP server for Claude Desktop on 3P? Is MDM my only option?**

MDM is one of three routes for adding a managed MCP server (a connector you deploy to users' devices). Pick the one where you already manage your configuration:

- **Enterprise Admin Console:** open **Organization settings**, go to the **Connectors** page under **Desktop 3P**, and under **Managed MCP servers** click **Add > Blank**.
- **In-app configuration window:** open **Connectors** and click **Add server**.
- **MDM or a bootstrap server:** put an entry for the server in the `managedMcpServers` key.